**How `metadata` merges on Update User Profile**

`metadata` is an optional map of string values in the body of the Claude API's Update User Profile endpoint, `POST /v1/user_profiles/{user_profile_id}`. The pairs sent are merged into the metadata stored on the profile. A key that is provided overwrites its existing value, a key that is not provided is left unchanged, and a key set to an empty string is removed. In this body, with key names chosen for illustration, `plan` is written, `old_tag` is deleted and every other stored key remains:

```json
{
  "metadata": {
    "plan": "team",
    "old_tag": ""
  }
}
```